**Writing the on-call runbook for Inference hooks. Who can restore enforcement by hand after a breaker trip, and what's the catch?**

An Owner can, by turning **Enforce verdicts** back on, and that is allowed at any time. There is no need to wait for the automatic reset. In Inference hooks, a Claude Enterprise feature, the circuit breaker stops enforcement after sustained failures from your AI security server, and Anthropic starts automatic recovery checks 3 minutes later. The catch: configuration changes made by an Owner stop those automatic checks. Note in the runbook that anyone who edits the configuration during a trip should not count on the checks to resume enforcement.